"Claude for Security Leaders: Cyber 101 Virtual Workshop with Tenex" is a session run by Anthropic together with Tenex, one of Anthropic's partners. It is described as a live session of 90 minutes and is listed as available on demand. Its subject has two parts: what changed in security during the year, and what security teams should do in response to those changes.